Developers who host their own sandbox for Claude Managed Agents meet worker-related names both in code and in the terminal. In the `ant` CLI, Anthropic's command-line tool, the commands are `ant beta:worker run` and `ant beta:worker poll`. In code, the toolset name is `beta_agent_toolset`, the poller is `environments.work.poller(drain)`, and `EnvironmentWorker` has `run` and `handle_item`. Waking can also be triggered by a webhook, which is called webhook-driven wake. All of these fall under self-hosted sandboxes.